At a subtitle-translation studio, the agent's background process runs on a Mac under a dedicated account named `subsworker`, while the administrator logs in under her own name. She needs a folder where the agent's saved glossary can land.

The glossary is a memory store in Claude Managed Agents (beta on the Claude API), which a self-hosted worker process downloads under `/mnt/memory`. Because the macOS root volume is read-only, the real directory goes on the data volume:

```bash
sudo mkdir -p /System/Volumes/Data/mnt/memory && sudo chown "$USER" /System/Volumes/Data/mnt/memory
```

`$USER` is her own username, so she replaces `"$USER"` with `subsworker` to make the worker's user the owner. A line in `/etc/synthetic.conf` then links `/mnt` to `/System/Volumes/Data/mnt`. Another location is possible if that line's path is changed to match, but Anthropic has tested only `/System/Volumes/Data/mnt`.